**The `organization` target and marketplace defaults**

The `organization` target of Set Plugin Installation Setting, in the Plugins API for Claude Enterprise organizations, addresses a Plugin's organization-wide installation setting. Writing it has a side effect: the Plugin stops inheriting the default of its marketplace. This happens even when the value written is identical to that default, so a POST to `/v1/organizations/plugins/{plugin_id}/installation_settings/organization` ends inheritance whether or not the value differs.